**One year in, what community-facing results is the MCP Governance Working Group supposed to show?**

Among its twelve-month success criteria, stated as due by 2027 Q4, two concern the wider Model Context Protocol community. First, a second "State of MCP Community" post is to be published; the first post is a work item targeted for 2027-05-31. Second, the onboarding and mentorship culture is to have produced at least 3 tier-promotion mentions that cite the Working Group's work. The tiers are those of MCP's contributor ladder, through which people advance in the project. The twelve months run from the charter approval date, and 2027 Q4 assumes approval in November 2026.